**No reply after applying for science credits**

Weeks ago, neuroscientist Kenji Morita asked Anthropic for free API credits through its form for researchers. The monthly review date has passed, his inbox holds nothing from Anthropic, and he worries that nobody read what he wrote.

Anthropic carefully reviews all entries to its AI for Science Program, with evaluations on the first Monday of each month. Because of the substantial number of applications it receives, it cannot provide individual responses to submissions that are not approved. Kenji should therefore not wait for a personal rejection letter or written feedback. Successful applicants have up to $20,000 in API credits applied to their account for a 6-month period.

His project can still go ahead with Claude. A Claude Console account gives immediate API access without contacting Anthropic, and he can purchase API credits himself.